**Building a cost forecast for Claude on Agent Platform. Where are the prices, and is the model the only variable?**

Prices for Claude Models on Google Cloud (Google managed) are listed on Google Cloud's Generative AI pricing page, and Google Cloud is also the company that invoices you for the usage.

Your forecast needs at least one more input: the endpoint type. What you pay depends on whether requests go through a global, multi-region, or regional endpoint. On Claude 4.5 and later models, multi-region and regional endpoints cost 10 percent more than global endpoints, so note which region value your client uses (`"global"`, `"us"` or `"eu"`, or a single region such as `"us-east5"`).